**Briefing: who makes the Graph Maker plugin and what it includes**

*What it is.* The Claude marketplace on claude.com carries a plugin called Graph Maker, which takes numbers that a user has and presents them as a graph. Its listing offers an "Add to Claude" link.

*Who is behind it.* The maker is Pagespool. On the listing, the developer tier reads Verified, and the marketplace explains the term this way: "Verified plugins come from developers whose identity Anthropic has verified." The label, as worded, is about the identity of the developer.

*What comes with it.* Two components appear under the heading "What's included":

- **Pagespool for Chart.js**, which connects to api.pagespool.com.
- **graph-maker**, which is described as being for use when someone has numbers and wants to see them as a graph or a chart.

*When graph-maker applies.* Its description gives examples of data that suit a line graph: temperatures, running times, savings, sales, visitors, prices and the growth of a puppy. The list mixes personal records, such as savings and running times, with figures such as sales and visitors. The description mentions a bar chart as well.

*Names to keep apart.* Graph Maker, capitalized and written as two words, is the plugin as a whole. The lowercase, hyphenated graph-maker is one of the two components inside it.